After months of service, a property-management agent's saved notes have become a heap. The same boiler problem appears four times, and useful details sit in old conversations that never made it into the notes. The developer is considering a weekend of manual tidying.

Claude Managed Agents has a feature named Dreams for reorganizing this material. A dream is a job with two inputs: a memory store, which is the collection of text documents an agent reads and writes across sessions, and past session transcripts. The job reads both and writes a new, reorganized memory store.

Two details matter for the property agent. The transcripts are read alongside the notes, so the job sees the earlier conversations as well as what was saved. The result arrives as a new memory store holding the reorganized content.